Omitted match settings come back filled in when you allow a host in a Claude Tag Bundle through the beta Claude Tag API (Claude Enterprise organizations only). Supplying just `match={"hosts": ["status.example.com"]}` yields `"ports": [443]`, `"methods": ["GET", "HEAD", "OPTIONS"]`, `"path_patterns": null`, and `"condition": null` in the response's `match`. Alongside it are an `id` starting with `apr_`, plus `bundle_id`, `action`, `read_only`, `created_at`, and `updated_at`. The whole object represents the new domain entry, and its `type` is `bundle_domain`.